The Zoom plugin's "Meeting Details with Event Subscription" guide, in the partner-built area of anthropics/knowledge-work-plugins, lists four prerequisites. The developer needs a Zoom app that uses OAuth or Server-to-Server OAuth, and the app needs the `meeting:read` scope for the REST API. Event subscriptions must be configured for meeting events. Finally, there must be an HTTPS endpoint for receiving webhooks. For scope validation and permission checking, the guide points to the plugin's Authorization Patterns reference.